**What can the Insider One plugin for Claude actually call? I'm mostly interested in email.**

Email is what all of its listed tools cover. The Insider One plugin in the Claude marketplace lists three tools:

- `list_email_campaigns`
- `get_email_campaign_analytics`
- `get_email_overall_analytics`

As the names indicate, the first lists email campaigns, the second gets email campaign analytics, and the third gets overall email analytics. The listing describes the plugin's component, Insider MCP, as giving controlled, read-only access to Insider CDP and APIs through natural-language queries.